An image, video, or audio file that Claude generates with the code execution tool may arrive with a signed credential. On the Claude API, this holds for supported files of those three media types, including ones that skills created, when you download them using the Files API. The signed credentials that these downloads carry are C2PA Content Credentials.